A script that skips the SDKs can still reach the stores, memories (text files) and memory versions (immutable snapshots) of Claude Managed Agents, either with `ant beta:memory-stores ...` commands or with plain HTTP. Memory stores are in public beta: HTTP requests carry the `agent-memory-2026-07-22` header, and combining it with `managed-agents-2026-04-01` yields a 400. Archiving cannot be undone. These requests all start from the base path `/v1/memory_stores`:

```
GET    /v1/memory_stores/{memory_store_id}/memories
GET    /v1/memory_stores/{memory_store_id}/memory_versions
POST   /v1/memory_stores
POST   /v1/memory_stores/{memory_store_id}/memories/{memory_id}
POST   /v1/memory_stores/{memory_store_id}/archive
```